**Getting connector and plugin activity for an organization**

Plugin activity and connector activity are reported by two separate analytics endpoints. GET /v1/organizations/analytics/plugins yields `AnalyticsPluginActivity` items, while GET /v1/organizations/analytics/connectors yields `AnalyticsConnectorActivity` items, each wrapped in a `SyncPageCursor`. A program written with the Anthropic Python SDK reaches them through the `analytics` group under `client.organization`: the plugin data comes from `client.organization.analytics.plugins.list(**params)` and the connector data from `client.organization.analytics.connectors.list(**params)`.

```python
analytics = client.organization.analytics
plugin_activity = analytics.plugins.list(**params)
connector_activity = analytics.connectors.list(**params)
```